The BoardWise MCP server, a Claude marketplace plugin for licensed professionals facing state licensing-board matters, provides four tools:

- `get_board_guidance`
- `get_response_letter_guidance`
- `find_relevant_guide`
- `get_resources`

BoardWise is described in its listing as read-only and educational, and all of its responses are general educational information, not legal advice. Three of the tool names begin with `get_`, and one begins with `find_`.